**Q: I've spent years in commercial pharma. Is anyone in our corner of the industry saying anything about Anthropic's models?**

Chris Mansi, MD, CEO and co-founder of Viz.ai, addresses commercial pharma directly on Anthropic's healthcare solutions page. He says those teams are entering an era in which real-time clinical intelligence and AI agents fundamentally change how therapies reach the right patients at the right time. His verdict on the technology is: "Anthropic's models are unmatched in their reasoning capabilities and safety design." Mansi adds that the collaboration accelerates a shared mission "to ensure that clinical-grade agentic AI becomes a trusted, transformative force across global pharma." These are his assessments as Viz.ai's chief executive.